**Q: I'm new to securing AI agents. Why does it matter so much that each agent has its own identity? Couldn't we start with permissions and logging?**

Permissions and logging both depend on identity. Anthropic's guide "Zero Trust for AI Agents" says identity and authentication form the foundation for every other security capability. Without verifiable identity, an organization cannot enforce access controls, maintain audit trails, or attribute actions to specific agents. The guide describes agents that lack distinct identities as operating in an attribution gap. In that gap it becomes impossible to enforce Least Agency, under which agents receive only the access required for their specific function. Verifiable identity is what lets you attribute actions, enforce access controls and conduct meaningful audits.